**Q: For Linked billing with Claude Platform OAuth, do we have to create anything inside the customer's Anthropic account? I'd assumed we'd need a service account over there.**

You don't put a service account in the customer's organization. Linking a customer for billing involves two Claude organizations, meaning organization accounts with Anthropic: your company's and the customer's. These pieces of the integration sit on your side:

- the OAuth app, which identifies your product to `auth.claude.com`
- the user profiles, each a record standing for one of your customers
- the operator service account, which your back end authenticates as to bill a customer

The customer brings its own Claude organization, and the resulting connection ties that organization to one of your user profiles. Claude Platform OAuth is a Beta Service, so behavior can change during the beta.